A freelance developer inherits a client's app that embeds Zoom through an SDK release that nobody has updated in a long time. She wants to bring it current without breaking what already works, and she would like a process that she can repeat for her next client.

The SDK Upgrade Workflow (Changelog + RSS) was written for this job. It is a reference file, `skills/general/references/sdk-upgrade-workflow.md`, in the partner-built Zoom plugin of the anthropics/knowledge-work-plugins GitHub repository. The Zoom plugin is a Claude plugin for planning, building and debugging Zoom integrations. The file describes a reusable process for upgrading Zoom SDK integrations from an older customer version to the latest with low regression risk. It collects releases from the RSS feed of Zoom's developer changelog, divides the upgrade into hops between versions, and validates each hop before moving on.